A merge, auto-merge, or force-push command phrased in an unusual way can get past both checks that stand ahead of GitHub's branch rules. One check is text matching: permission rules deny the usual commands for those actions. The other is a model's judgment, applied by auto mode's check to commands that match no rule. These two checks run on the commands that Claude runs in a session of PR Steward, the GitHub pull request agent, in an Anthropic-hosted environment.